Oluwaseun has to restructure a core module in his company's inventory software. Dozens of files import it, tests will fail partway through, and the job will take many hours. His fear is a helper that either halts at the first failure or makes important choices without asking.

Anthropic describes how Claude Code, its coding product, approaches multi-hour refactors and migrations. A refactor reorganizes existing code, and a migration moves it to a new system or version. Anthropic says Claude Code is designed to follow imports across the repository, run the user's tests and keep going when something breaks. It is also designed to check with the user when it needs a decision.

For Oluwaseun, that design means a failing test is not meant to end the work, while questions that need his decision come back to him.